Imagine that a permissions change leaves a platform's Cloud Storage bucket unreachable on a Friday evening. The right response is immediate: get access working again and notify the Anthropic account team without waiting for Monday. Delay risks permanent loss, because Enterprise Frontier Safeguards (EFS, in beta on Claude Models on Google Cloud (Google managed)) stores retained prompts and responses in that bucket, and any record that can't be written within 72 hours is lost.